**I was going to have one LLM judge read my Claude coding agent's whole run and give an overall grade. Simple, no?**

Simple, but it leans on the weakest signal. For agents, grading the transcript for whether it said the right things tells you least, so limit it to process guardrails: did the agent ask before deleting, and did it avoid leaking the secret?

Correctness should come from code that inspects the end state of a throwaway workspace, such as passing tests and a clean diff. A model judge then fills the gap by covering only the taste dimensions those checks cannot see: how readable the change is, whether it is minimal, and the quality of the PR description.